**Did Claude really call that service?**

A record in a sales team's connected CRM looks different from yesterday, and the sales operations analyst wants to know whether Claude Tag sent a request there. An Owner downloaded the hourly JSON export from the **Network events** tab of the **Activity** page and found nothing. That doesn't settle the question: the export is best effort, and a request can go through without an entry.

The analyst should combine trails:

- Check the CRM's own audit log as well as the export. Actions Claude takes as itself appear there under the service account created for the connector.
- On the Enterprise plan with the Compliance API enabled, also check the session's transcript, which includes Claude's tool calls and their results.

If the organization is on another plan or hasn't enabled the Compliance API, the service's audit log and the export are the two checks to use.